An enrollment link's `expires_at` value falls about an hour after the link is created. Up to that time, the end customer can open the link, more than once if needed, to reach Anthropic's Verification Portal and link their Claude Platform user profile to their Anthropic organization. Given the short window, create the link at the moment the customer asks for it, for example when they click a button in your product. Don't prepare it in advance for an email they might read later.